# Hidden vulnerabilities and exploit chains in government systems

Government agencies must protect the services they provide from being disrupted by cyber attacks. Anthropic made this point when it announced Claude Mythos 5.2 in AWS GovCloud (US) on November 30, 2026, and it named critical services that support benefit payments, emergency response and public health.

## Why serious flaws go unseen

Code that is checked one service at a time can still contain serious vulnerabilities that stay hidden. Among these are flaws that come from the way systems connect and work together.

An **exploit chain** is a set of weaknesses linked together by an attacker. Each weakness may look minor on its own, but the chain can allow attackers to access sensitive information, gain control of systems or disrupt key services.

## Where Claude fits

Anthropic says that Claude helps teams know where they are vulnerable and what to fix first. For Claude Mythos 5.2 specifically, the company stated in the November 30, 2026 announcement that the model catches more vulnerabilities than Anthropic's previous models and is better at reproducing and fixing them.

## What remains with people

Anthropic also sets a limit on the model's role. Claude Mythos can find vulnerabilities and draft fixes, but the company says that three tasks take people who know their systems: verifying the findings, deciding what matters most, and approving each fix.